**The Linear connector for Claude has a create_document tool, correct?**

It doesn't appear on the list. In the Claude marketplace, the Linear connector shows two document tools, `get_document` and `list_documents`, and neither is named for creating or updating. A third, separately named tool, `search_documentation`, is for searching documentation. The connector's tools with create or update in their names cover other things: `create_issue` and `update_issue` for issues, `create_project` and `update_project` for projects, and `create_comment` for comments. Among the 22 listed tools, documents get only the get and list forms.